**We lean heavily on tracing in Datadog, and I'm curious what Claude can reach if we add the connector. What's there for traces and spans?**

Three of the 24 tools in the Datadog connector for Claude deal with this area. One is named for traces, `get_datadog_trace`, and two are named for spans, `search_datadog_spans` and `aggregate_spans`. Going by the names, that gives you a get operation on a trace plus search and aggregate operations on spans. The connector's marketplace listing says you work with Datadog telemetry from Claude in natural language, so you can put your tracing question in ordinary words.